A developer who wants to reach the Claude API from PHP code first needs an interpreter at version 8.1.0 or newer. With that requirement met, one Composer command brings in two packages:

```bash
composer require "anthropic-ai/sdk" "guzzlehttp/guzzle:^7"
```

The second package is Guzzle, an HTTP client that Anthropic recommends for this library. The first package, `anthropic-ai/sdk`, is the Anthropic PHP SDK itself.